**Where code, docs and templates go in a skill directory**

Executable code for deterministic or repetitive tasks, documentation that is loaded into context only as needed, and files that end up in the output (templates, icons, fonts) each have their own folder in a skill: `scripts/`, `references/` and `assets/`, in that order. All three are optional and are called bundled resources. What a skill cannot omit is SKILL.md, whose Markdown instructions come with YAML frontmatter that must contain a name and a description. This layout comes from "Anatomy of a Skill" in the skill-creator skill, part of the anthropics/claude-plugins-official GitHub repository.